**Q: There seem to be two similar screen share events in the Zoom Video SDK for Web. How do their payloads differ?**

You're likely looking at `active-share-change` and `peer-share-state-change`. The first fires when someone starts or stops sharing, and it reports a `state` of `'Active'` or `'Inactive'`. The second fires when a peer's share state changes, and it reports an `action` of `'Start'` or `'Stop'`. Both include a numeric `userId`, but the other field differs in name as well as in values. The partner-built Zoom plugin for Claude documents them in its events reference:

```typescript
client.on('active-share-change', (payload: {
  state: 'Active' | 'Inactive';
  userId: number;
}) => {});

client.on('peer-share-state-change', (payload: {
  action: 'Start' | 'Stop';
  userId: number;
}) => {});
```